**Q: `PermissionUpdate` has a pile of fields. Which ones go with which operation?**

In the Python Agent SDK, the fields of `PermissionUpdate` (the dataclass for changing permissions from code) pair up with the operation named in `type`. The rule operations `addRules`, `replaceRules` and `removeRules` use `rules`, a list of `PermissionRuleValue`, along with `behavior`, which is `"allow"`, `"deny"` or `"ask"`. The `setMode` operation uses `mode`, a `PermissionMode` such as `"plan"`. The `addDirectories` and `removeDirectories` operations use `directories`, a list of strings. All four fields are optional and default to `None`.

```python
PermissionUpdate(
    type="addRules",
    rules=[PermissionRuleValue(tool_name="Bash")],
    behavior="ask",
)
PermissionUpdate(type="setMode", mode="plan")
PermissionUpdate(type="addDirectories", directories=["/tmp/build"])
```